**Comparing stock returns over one shared window**

Measuring the subject company from Feb 19 and its peers from Feb 28 is the kind of mismatch an earnings preview must not contain. Year-to-date, 1-year, 30-day and 90-day returns need identical start and end dates across tickers. The shared base is the earliest trading day that appears for all of them in `prices.csv`, so a late-starting ticker moves everyone to the first overlapping date, and the appendix lists that date for each return. This is the Date Consistency Rule of `earnings-preview-single`, a skill in the S&P Global plugin in anthropics/financial-services.